"The email you used is either associated with an existing account or an account that was active within the last 30 days." This is a message that Claude can show at sign-up. It may appear when a person has deleted a Claude account and then tries to create a new one. The message refers to the email address entered for the new account, and it comes up when someone with a deleted account has made multiple attempts to create new accounts using that same address.